If the goal is a quick experiment on a developer's own machine, with Claude calling a private MCP server through an MCP tunnel (Claude Platform, research preview), the least work comes from Docker Compose with manual credential provisioning. The MCP tunnels quickstart takes that route for local testing. A production rollout is a different case, and the guides written for it are titled Deploy with Helm and Deploy with Docker Compose.